**Reference card: what the C# SDK handles, and what you handle, for EFS storage calls**

Use this card when a C# program calls the Admin API to set up customer-owned storage on Amazon S3. Customer-owned storage belongs to Enterprise Frontier Safeguards (EFS), a beta, and keeps a workspace's Sealed Safety Data in your own bucket. An External Storage is Anthropic's record of that bucket.

| Item | Who supplies it |
|---|---|
| Access token with the `org:admin` scope | You, in `ANTHROPIC_AUTH_TOKEN` |
| Sending the credential | The SDK |
| `anthropic-version` header | The SDK |
| `anthropic-beta: efs-2026-10-01` on External Storage requests | The SDK |
| `efs-2026-10-01` on workspace requests that set `inference_data_privacy` | You |

**The credential.** Every request needs the `org:admin` token, and the account that owns the token must have the admin role.

**The environment.** Run the program where no API key is set:

```bash
export ANTHROPIC_AUTH_TOKEN="<access token>"
unset ANTHROPIC_API_KEY
```

With both variables present, the C# SDK sends the API key and your token goes unused.

**The beta value.** Attaching and detaching a bucket are workspace requests that set `inference_data_privacy`. The SDK leaves the EFS beta header off these requests, so your code has to pass `efs-2026-10-01` to the SDK. Working External Storage calls therefore tell you nothing about whether your attach call carries the header.

**Refusals.** When the API refuses a request, the C# call fails, and the error's text holds the whole response body. Log that text in full and read `error.details.error_code` from it.